**I hardcoded 64 and 1,000 as workflow thread constants in my capacity planner. Safe to rely on?**

Treat both as guides. Claude Managed Agents (beta) puts two server-set thread limits on a dynamic workflow run, which the agent starts for work with many pieces, and neither is configurable.

The first is concurrency: 64 threads working at once in one run today. At that point the run creates no more until one finishes. The API doesn't promise this number.

The second is 1,000 threads over the run's life. A run that goes over the server's limit ends with `result.error.type: "thread_limit_error"`. A run's thread count might still pass 1,000, though, so a planner or validator that rejects anything above 1,000 as impossible would be wrong.